**Q: Under which EFS statuses am I supposed to go to support rather than fix things myself?**

After Anthropic's decision on Enterprise Frontier Safeguards (EFS, in beta), **Contact support** in the Verification Portal is the next click in three situations. The first is **You're approved** with **Set up organizations**, where the EFS terms aren't open to your company and you want EFS. The second is **Setup isn't open for this organization yet**, where you're approved but the organization can't accept the terms. The third is **Not eligible yet** when the page doesn't say when you can apply again.

Two situations need no support: **Approved** with **Finish setup** leads on to setup, and **Not eligible yet** with a stated time means waiting and then clicking **Apply again**.